**Who owns a Claude Tag channel session**

A Claude Tag channel session, meaning a session Claude ran from a Slack channel, belongs to Claude's own identity and not to the person who made the request. Two conditions govern who sees it on claude.ai. The account must be in the Claude organization paired with the Slack workspace, and the person must be someone who could see the conversation in Slack. Everyone else who follows the session link gets a not-found page, with no permission error shown.